**Troubleshooting: four Claude integration questions**

These entries reflect the answers graded in the Claude Cookbook RAG guide's evaluation, published July 2, 2024.

*A Claude API stream pauses while a tool call is being produced.* This can be normal behavior. A delta is an incremental update sent during streaming. Text deltas are simple text updates, whereas `tool_use` deltas carry partial JSON strings for the `input` field. Because the model emits one complete key-value pair at a time, there may be delays between `tool_use` streaming events.

*A file that uploaded on claude.ai is too large for the Claude API.* The two surfaces had different file size limits at the time of the evaluation: 10MB for uploads on claude.ai and 5MB for uploads through the API. Under those limits, a 7MB file fit on claude.ai but exceeded the API limit.

*It is unclear which Claude models a Bedrock region offers.* Ask the AWS CLI, which must be installed and configured first:

```
aws bedrock list-foundation-models --region=<region> --by-provider anthropic --query "modelSummaries[*].modelId"
```

Substitute your region, such as `us-west-2`, for `<region>`. The output lists the Claude models available in that region.

*An embedding request does not say what kind of text it contains.* In retrieval augmented generation (RAG), both knowledge base passages and search questions get embedded. The `input_type` argument specifies the type of input text, and it takes one of two values, "query" or "document".